**Troubleshooting: setting up Claude in the Microsoft Foundry portal**

**There is no Discover or Build menu.** Check the **New Foundry** toggle. With it off, you are in the classic layout. There you find and deploy models from **Model catalog** in the left pane, and you see deployments and their endpoint details in **Models + endpoints** under **My assets**. With the toggle on, deployment starts at **Discover**, then **Models**, and the **Target URI** (endpoint URL) and **Key** (API key) are on a deployment's **Details** tab under **Build**, then **Models**.

**The catalog lists the model once, though it supports two hosting options.** This is expected. Claude models in Foundry can be Hosted on Azure or Hosted on Anthropic, but each gets a single catalog entry. In the new portal, select **Deploy**, then **Custom settings**, and choose hosting through **Model version**.

**The portal asks about marketplace terms and an industry.** That step appears on your first Claude deployment. Review the Azure Marketplace terms, select an industry, and select **Agree and Proceed** to subscribe to the offer.

**Claude Opus 5.6 offers no Azure hosting.** In Foundry, `claude-opus-5-6` is hosted only on Anthropic. For Azure hosting or a US Data Zone deployment, pick an Azure-hosted model. If you stay with Claude Opus 5.6, check its data retention requirement first.

**You have no resource to deploy into.** A deployment lives inside a Foundry resource, which holds security and billing configuration. Create or select one at https://ai.azure.com/ in an Azure region where your model is available, or create a Foundry project, which makes a resource for you.